A secure-coding coach answers questions from C programmers using `claude-opus-5-5`. If a question is refused, the developer wants to resend it to `claude-opus-4-8` without paying full price to cache the conversation again, and without two diverging copies of the request code.

Fallback credit, in beta on the Messages API, returns a token with the refusal that makes the retry cheaper. In the Python SDK, one helper serves both calls, so the beta header and settings match:

```python
client = anthropic.Anthropic()
messages = [{"role": "user", "content": "How do I prevent buffer overflows in C?"}]

def send(model, messages, token=None):
    return client.beta.messages.create(
        model=model,
        max_tokens=1024,
        cache_control={"type": "ephemeral"},
        messages=messages,
        fallback_credit_token=token or anthropic.omit,
        betas=["fallback-credit-2026-07-01"],
    )

response = send("claude-opus-5-5", messages)
details = response.stop_details
if details and details.type == "refusal":
    token = details.fallback_credit_token
    response = send("claude-opus-4-8", messages, token)
print(response.model)
```

The check confirms that `stop_details` exists and that its `type` is `"refusal"` before retrying.